A front-end developer on a MacBook keeps typing descriptions like "there's a red box mentioning a null reference, somewhere near line 47." The typing is slow and the details get lost.

Claude Code can look at the picture itself. It sees images such as error dialogs, UI mockups, whiteboard photos and Figma exports. There are two ways to hand one over: drag the screenshot straight into the terminal, or paste it from the clipboard with Ctrl+V.

Mac users should watch the shortcut. On macOS the paste key for this is also Ctrl+V, not Cmd+V. So the developer captures the error dialog to the clipboard, presses Ctrl+V at the Claude Code prompt, and adds a short question such as "what's wrong here?"